**Q: An agent turn got refused in Claude Managed Agents and nothing retried it, even though I set up client-side fallback for my SDK. Bug?**

Not a bug. Client-side fallback is the beta SDK middleware that retries a refused request on the next model in your list, and it is available only on the Messages API. Managed Agents falls outside it, so the middleware will not step in for a refused agent turn. You have to handle that turn separately; Anthropic's "Refusals and fallback" guide describes how to deal with a refused turn in Managed Agents. The middleware remains useful for code in the same project that calls the SDK's beta Messages methods.